# Checklist: idle Claude Desktop sessions are still deleted after a retention change

Administrators of Claude Desktop on third-party (3P) keep users' idle sessions by changing three keys: `chatSessionRetentionDays`, `taskSessionRetentionDays` (earlier name `coworkSessionRetentionDays`, the one used on a Claude apps gateway), and `codeSessionRetentionDays`. If automatic deletion continues, check these causes.

**The change hasn't arrived.** The app can delete under the old period until it sees the new one. For a server, that is the next configuration check, by default every 10 minutes. For an MDM profile, it is when the profile reaches the device. Restarting isn't necessary.

**The MDM profile was edited, but a bootstrap server is in use.** Such devices ignore these keys in the profile. Edit the server's response instead. In either source, use `3650`, the longest period, or leave the keys out so that sessions stay until the user deletes them.

**The wrong macOS profile was edited.** When Macs get the keys from MDM and have a machine profile for the app, change the machine profile, then remove the three keys from any user profile.

**An Enterprise Admin Console policy is incomplete or ranked too low.** The per-group permission policy needs all three keys at `3650` and a rank above the users' other policies. An omitted key leaves the earlier period in force. Covering all users takes `3650` in the organization-wide settings and in each per-group policy that sets any of the keys.

**Another gateway policy matches first.** By default, a Claude apps gateway uses only the first matching policy and fills its gaps from the catch-all policy, so the session-keeping policy must also carry its users' other settings. For all users, set `3650` in the catch-all, keep it last, and repeat the values in every policy that sets any of the three keys.